**What an MCP client does after the sub-path metadata is missing**

A missing document at the endpoint-specific address, for instance `/.well-known/oauth-protected-resource/mcp`, does not end discovery for an MCP client. Under version 2026-07-28 of the Model Context Protocol (MCP) specification, the client makes one more attempt on the same MCP server, this time leaving off the endpoint path. If the server keeps its protected resource metadata there, the client obtains the authorization server URL from it. That second request is `GET /.well-known/oauth-protected-resource`, the root well-known URI.